Trust in a signing key registered directly on an Anthropic federation issuer does not lapse by itself: the key is accepted for as long as it stays listed. Teams federating SPIRE workloads with the Claude API through an inline JWKS therefore delete each superseded key after the tokens it signed have expired, and register each incoming key ahead of its first use by workloads. This recurs often, since SPIRE's default JWT key rotation follows its CA schedule of 24 hours, the setting named `ca_ttl`.